The Escalation table in the privacy-legal practice profile template, from Anthropic's claude-for-legal repository, sets conditions for three kinds of routine work. A routine data subject access request (DSAR) is escalated on unusual scope, litigation hold or potential dispute. A customer data processing agreement (DPA) negotiation goes to the general counsel (GC) when terms fall outside the playbook's fallbacks. A privacy impact assessment (PIA) for high-risk processing goes to the GC or data protection officer (DPO) for biometric data, children or automated decisions.